**Genius Council: a decision plugin in the Claude marketplace**

Genius Council is a plugin in the Claude marketplace on claude.com, credited to Lex from SigmaStudioz. It takes a real decision, puts it to ten named problem-solving habits, and returns one call. The name reflects the plugin's organizing idea: the ten habits are treated as members of a council, and each member stands for a particular way of working on a problem.

The plugin contains a single component, a skill called `genius-council`. Its description says that it weighs a real decision "through ten named problem-solving habits at once." The plugin's name is written as two capitalized words, while the skill's identifier is lowercase and hyphenated.

Ten habits are available, but the listing does not promise ten opinions on every question. It uses the word "seat" for choosing which members take part, and it states the rule for that choice: a member is seated only if its habit, or way of working, changes the answer on the facts that were supplied. A member whose approach would leave the answer as it is stays out.

A second rule governs what the seated members say. A member's contribution is called a take, and according to the listing each take is built on the supplied numbers. Both rules tie the council to the material provided with the decision. The supplied facts determine which members get a seat, and the supplied numbers are the basis for what each seated member contributes toward the one call that Genius Council returns.